# Timeline: one issue in the Long-Horizon Coding Agent Demo, as seen on GitHub

The Long-Horizon Coding Agent Demo (anthropics/riv2025-long-horizon-coding-agent-demo, now archived) uses reactions, labels and a branch to steer and report on a Claude agent. This timeline follows a single feature request.

**Beforehand.** Three labels must exist for the workflows: `agent-building`, `agent-complete` and `tests-failed`. Each is created with a `gh api` call, such as:

```bash
gh api repos/OWNER/REPO/labels -f name="agent-building" -f color="FBCA04" -f description="Agent is actively working on this issue"
```

The Actions variable `AUTHORIZED_APPROVERS` also has to be set. It lists, separated by commas, the GitHub usernames that can approve builds.

**Request.** A user files an issue describing the feature.

**Voting.** Users add reactions to the issue, and these votes prioritize what gets built.

**Approval.** An authorized user adds a reaction to approve the issue.

**Detection.** The issue poller, which runs every 5 minutes, finds approved issues and orders them by vote count.

**Build.** The agent works on the feature, and its progress appears as commits pushed to the `agent-runtime` branch. The `agent-building` label means that the agent is actively working on the issue, and `tests-failed` means that tests failed during the agent build.

**Completion.** The `agent-complete` label is added once the agent has finished.

**Preview.** The deploy preview workflow builds the app and deploys it to CloudFront.